"Two-page discipline" is a formatting note in the Corporate Development (Corp Dev) template of the S&P Global tear-sheet skill. It tells Claude to mentally estimate the page count before rendering the tear sheet. The template warns that Strategic Fit (3 long bullets) combined with Integration Considerations (4 bullets) can alone consume a full page. If that is the case, the Strategic Fit bullets are the ones to compress first.